A long Claude API conversation can accumulate tool calls, tool results, and thinking blocks. From September 29, 2025, a beta feature could clear the older tool calls and results as token limits came near. Thinking blocks were covered a month later, on October 28, 2025, by thinking block clearing (`clear_thinking_20251015`). Both capabilities belong to context editing, the feature for managing conversation context automatically.